**Path-scoped rules in `.claude/rules/` (Claude Code)**

A path-scoped rule is a Claude Code instruction file kept in `.claude/rules/`, part of the central `.claude/` folder at the repository root. The rule has a `paths:` glob, a pattern that identifies the files it applies to. It loads on demand, for instance when Claude uses the Read, Write, or Edit tool on a file matching that glob. Pick it over a per-directory `CLAUDE.md`, which is stored beside the code, if you want all conventions in one place or one rule applies to many scattered paths.